**Add a scope**, when repeated after the first Keycloak setup for self-hosted Claude Managed Agents, has four steps. The administrator creates a realm role, creates a client scope, and adds the client scope to the deployment's client as optional. The fourth step, skipped during the first setup, assigns the role to any users that the scope's agents already have and then runs the role removal test. In that test, a tool call made without the needed role must leave `did not accept` in the session's deployment log.